Cloud storage connectors in Claude Cowork give Claude access to documents that do not live on the local machine. They include SharePoint or OneDrive via Microsoft 365, Google Drive and Box. Connectors for CRM and project tools are also common, including Notion, HubSpot, Salesforce, Asana, Linear and others, depending on what the team uses and where its real data lives. For many users, the highest-value first connectors are email and cloud storage.